**Custom home screen widgets in Claude for Android**

Custom home screen widgets are a Claude for Android feature, in beta on the Pro, Max, and Ultra plans. A user asks Claude for a widget in a chat, for example "Make me a home screen widget that tracks my water," or starts from a template in Settings > Widgets in the Claude app. The finished widget can then be added to the home screen of an Android phone or tablet. An incognito chat can't be used to make one. These widgets are a different thing from the Claude widget that starts a new chat.